**We've been burned by noisy scanners before. My understanding is that Claude Code's security review action for GitHub lets us filter out false positives and things we already know about. Is that correct?**

That is correct. The security review GitHub action for Claude Code applies customizable rules to filter out false positives and known issues when it analyzes a pull request. Anthropic also says that the action integrates with your existing CI/CD pipeline and can be customized to match your team's security policies. When it announced the action on August 6, 2025, Anthropic pointed to the documentation for step-by-step installation and configuration instructions.